An analysis tool that wants Claude Opus 5.6's reasoning summary and its final answer from one streamed request needs four parameters: the model ID, a `max_tokens` value, the user message and a thinking setting that opts in to summaries. Without the opt-in, thinking text from Claude Opus 5.6 is empty. In the Claude API TypeScript SDK, all four go to `client.messages.stream`:

```typescript
client.messages.stream({ model: "claude-opus-5-6", max_tokens: 64000, thinking: { type: "adaptive", display: "summarized" }, messages: [{ role: "user", content: "Analyze this problem" }] })
```